**Review comments on a "Claude links" block in a project README**

A pull request adds this block to the README of a service that calls the Claude API:

```markdown
## Claude links
- Lessons: https://platform.claude.com/cookbook
- Code samples: https://academy.claude.com/courses
- Term definitions: https://platform.claude.com/llms.txt
```

**Comment 1: the first two labels are swapped.** The address https://platform.claude.com/cookbook belongs to the Claude Cookbook, which holds replicable code samples and implementations. The step-by-step lessons on building with Claude are Anthropic's courses, and they live at https://academy.claude.com/courses. A teammate who follows the "Lessons" link as written would reach sample code instead of a guided lesson.

**Comment 2: the third link points to the wrong resource.** The llms.txt file is an index of the Claude Platform documentation that is optimized for large language models (LLMs). Definitions have their own page: the Claude Platform glossary covers key terms and concepts for working with Claude and language models. Please link to the glossary here, and keep llms.txt on a separate line with an accurate label.

**Suggested revision:**

```markdown
## Claude links
- Step-by-step lessons (courses): https://academy.claude.com/courses
- Code samples (Claude Cookbook): https://platform.claude.com/cookbook
- Terms and concepts (glossary): https://platform.claude.com/docs/en/about-claude/glossary
- LLM-optimized documentation index: https://platform.claude.com/llms.txt
```

The revision names each resource beside its purpose, so a reader can tell the four apart before clicking. It also makes the hosts easy to compare: the courses are on academy.claude.com, while the Cookbook, the glossary and llms.txt are all on platform.claude.com.